**The `anthropic-beta: ccr-byoc-2025-07-29` header**

`anthropic-beta: ccr-byoc-2025-07-29` is the header required by the API calls that create and delete Claude Code self-hosted environments, which are in public beta on Team and Enterprise plans. These are the same endpoints used by the **Cloud environments** admin page on claude.ai. Calling them from a script gives every CI run a clean test environment, and the runner that the CI job starts registers into it.

```bash
-H "anthropic-beta: ccr-byoc-2025-07-29"
```